`HEADERS` is a bash array that holds the curl flags for the four Claude Managed Agents headers. It is defined once, after the API key is exported, and each later curl call expands it as `"${HEADERS[@]}"`. The last entry is the beta header for Managed Agents.

```bash
export ANTHROPIC_API_KEY="your-api-key"

HEADERS=(
  -H "Content-Type: application/json"
  -H "x-api-key: $ANTHROPIC_API_KEY"
  -H "anthropic-version: 2026-10-21"
  -H "anthropic-beta: managed-agents-2026-04-01"
)
```